**Reply to a colleague whose terminal-agent numbers do not line up**

Hi Dana,

You asked why the Terminal-Bench score in the Claude Opus 5.5 system card can't be ranked against the scores from Anthropic's cost runs on Claude Managed Agents. They measure different things. The system card reports Terminal-Bench 4.0, run in Claude Code at `max` effort. The cost runs, dated August 27 to 28, 2026, used version 3.0 of this public terminal-agent benchmark, 74 tasks, at `high` effort. They aren't comparable with the public leaderboard either.

The environment was customized too. The agent didn't use the built-in Claude Managed Agents tools. It had a custom shell and a custom file editor, which the harness ran in a container belonging to each task. Eight tasks were fully offline. The rest lacked general internet access and could reach only an internal package mirror, a few task-specific sites, and a short download list that included the Python Package Index and GitHub.

Limits were more generous than the benchmark's own. Time was 2.5 times the stated limit, so the median task had 5 hours, the shortest 75 minutes, and the longest 20 hours. Memory was three times the specification, between 6 GiB and 96 GiB.

On your second question, be careful with a small gap between two models. Each score is a raw pass rate over 148 attempts, and single runs differed by 5 to 11 points.

For the budget sheet, Claude Opus 5, Claude Opus 4.8, and Claude Opus 4.7 all fell between $8 USD and $15 USD per task, at list prices with the 5-minute prompt cache lifetime. Add a footnote for Claude Opus 4.7, since 11 of its 148 attempts were ended by its output cap.

Regards,
Tomas